Before shipping a transcript view for a knitting pattern assistant, the developer writes a checklist of everything a Claude reply might contain apart from tool traffic. The draft has two entries, text and thinking, and the app calls the beta Messages endpoint from C#.

Four entries are missing. `BetaContentBlock`, the union type for beta response blocks in the Anthropic C# SDK, is narrowed with `TryPick*` methods. Outside its tool and MCP variants it has six: `Text`, `Thinking`, `RedactedThinking`, `ContainerUpload`, `Compaction` and `Fallback`. Added to the twelve tool and MCP variants, they make 18 in total.

`Compaction` needs particular handling in a transcript, because its `Content` can hold secrets and must not be displayed or logged:

```csharp
if (block.TryPickCompaction(out BetaCompactionBlock? compaction))
{
    Console.WriteLine($"compacted: {compaction.Content is not null}");
}
```

A null `Content` in that block means that compaction failed.